A Bash sandboxing policy for Claude Code is a set of managed settings with which an organization has the operating system limit where Claude's shell commands can write and which hosts they can reach. Its coverage is partial. Claude's file and web tools, command hooks, local MCP servers, and other processes run outside the policy's file, host, and credential limits. Administrators handle these with separate controls: permission rules for the file and web tools, the `allowManagedHooksOnly` key for command hooks, and managed MCP for local MCP servers. Bash sandboxing isn't a security boundary.